How does an enterprise stay in control when engineering work is carried out autonomously by agents? One Claude Marketplace listing answers with a short instruction: "Use approvals, policies, and audit trails." The listing belongs to Factory, the Claude-powered autonomous software engineering platform whose agents are called Droids. Those three mechanisms are the means of control that Factory names for its enterprise customers.